**I'm new to the Zoom Meeting SDK. My understanding is that I need a signed token for every single join, and that my backend should create it. Is that correct?**

That's correct on both counts. The token is called the JWT (JSON Web Token) signature, and it authenticates your application to use the Zoom Meeting SDK. It is generated server-side from two credentials: your SDK Client ID and your SDK Client Secret. The bot authentication reference in the Zoom plugin, found in Anthropic's knowledge-work-plugins repository, answers the question of when to use it with one word, "Always": every Meeting SDK join requires a JWT signature. A join that also passes a ZAK token (Zoom Access Key, which authenticates as a Zoom user) still needs the signature.